**Q: Market data in the OKX plugin for Claude: which data types, which instruments?**

The connector in OKX-Global-ATK-Simple, a Claude marketplace plugin with read-only access to the OKX exchange, can query these types of data:

- real-time prices
- order books
- candlesticks
- funding rates
- open interest
- mark/index prices
- 70+ technical indicators

According to the plugin's listing, those queries run across five kinds of market: spot, perpetual swaps, futures, options and tokenized stocks. A trader could therefore ask Claude for the funding rate on a perpetual swap, or for the order book of a spot market, through the same connector.